**Q: I'm new to the TypeScript Agent SDK. For each plan limit in the `/usage` report, can I see how much is used up, when it resets, and whether it's tied to a particular model?**

A: Yes, each row of `rate_limits.limits` in `SDKUsageReport` covers all three. `percent` is the share of the window used, from 0 to 100. `resets_at` is an ISO 8601 timestamp for when the window resets, and it can be `null`. The optional `scope` says what a scoped row is for, either a `model` or a `surface`, each with the server's `display_name` label.

```typescript
for (const row of report.rate_limits?.limits ?? []) {
  console.log(row.percent, row.resets_at, row.scope?.model?.display_name);
}
```

Here `report` is an `SDKUsageReport`, an experimental type exported by Agent SDK v0.3.273 and later.